mcp-server-fhir is a local stdio MCP (Model Context Protocol) server in the anthropics/healthcare GitHub repository. It gives an agent access to clinical data on any SMART-on-FHIR R4 endpoint, including Epic, Oracle Health (Cerner), MEDITECH, athenahealth, OpenEMR, HAPI and other conformant servers. It uses the SMART client_id that an organization has registered with its electronic health record system (EHR). Its README marks it experimental and pre-release: it is meant for evaluation against test or sandbox FHIR servers, it is not validated for clinical use, and its write tools should not be pointed at a production EHR.